**Anthropic Java SDK: where's the builder for `ContentBlockParam`?**

There isn't one. `ContentBlockParam` is a union, a class that represents one of several alternative kinds of value. Unions in the Anthropic Java SDK are an exception to the builder pattern that most request and response classes follow: they have no builder, and they have no `toBuilder()` method for making modified copies either.

You create a union by calling one of the static methods on the class. `ContentBlockParam.ofText()` is an example of such a method. So when a class in this SDK turns out to be a union, look through its static methods for the one that matches the kind of value you want, and call that to get your instance.